An office manager at a small architecture firm needs to tell staff that the team is moving to a new floor next month. The message is not a newsletter, not a list of questions and answers, and not a status update. She wonders whether Anthropic's example skill for company writing covers something like this.

It does. Skills are folders of instructions, scripts, and resources that Claude loads dynamically for specialized tasks. In Anthropic's GitHub repository anthropics/skills, the internal-comms skill includes this file:

```
skills/internal-comms/examples/general-comms.md
```

That file holds instructions for Claude on writing internal company communication that doesn't fit the standard formats, which it names as 3P updates, newsletters, and FAQs. An office-move notice belongs to none of those three, so `general-comms.md` is the guide that matches her message.